The ClickFunnels connector for Claude is built on what its marketplace listing calls a discovery-based design. The term describes an order of operations. Claude begins by exploring what is available in a category of the user's ClickFunnels data. After that step, it reads, creates or updates records on the user's behalf.